`ListResourceTemplatesRequest` is sent by a Model Context Protocol (MCP) client to request the list of resource templates a server has. A resource template describes resources available on the server through a URI template. In the 2026-07-28 schema the request is a JSON-RPC message whose `params` field, typed `PaginatedRequestParams`, is required.

```typescript
interface ListResourceTemplatesRequest {
  jsonrpc: "2.0";
  id: RequestId;
  params: PaginatedRequestParams;
  method: "resources/templates/list";
}
```